The ZoomInfo plugin is an entry in the Claude plugin marketplace on claude.com. It lets Claude search companies and contacts, enrich leads, find lookalikes, and get AI-ranked contact recommendations. Beyond these individual capabilities, the plugin comes with pre-built skills, which chain multiple ZoomInfo tools together into complete business-to-business (B2B) sales workflows.